**`taskOutputMaxChars` (removed in v2.1.277)**

`taskOutputMaxChars` is a former Claude Code setting. It was removed in v2.1.277, together with the `TaskOutput` tool that it sized, and setting it has no effect on current versions. Through v2.1.276, the key held the number of characters of a background task's output that Claude received inline when it read the task with `TaskOutput`. Claude now reads a background task's output file with `Read` instead.